# How to run a model-and-effort ladder on the Claude API

A model-and-effort ladder finds the cheapest Claude configuration that still meets your quality bar. `effort` scales how many thinking and tool-use tokens a model spends on a problem without changing which model runs.

1. Fix one eval and one bar. The Claude Cookbook guide "Cost Optimization on the Claude API" (August 9, 2026) used ten insurance claims and required 10/10.
2. List the rungs from most to least capable: Opus at high, medium and low effort, Sonnet at the same three levels, then Haiku.
3. Set effort explicitly for Opus and Sonnet, since defaults differ by model. Pass `None` for Haiku, because Haiku 4.5 takes no effort parameter.
4. Run every rung more than once. An identical configuration can produce a different pass rate and miss different items on each trial.
5. Record pass rate, request count and cost per task.

The Python loop below comes from that notebook, where `run_eval` and `adjudicate` are its own helpers and `OPUS`, `SONNET` and `HAIKU` hold model names.

```python
LADDER = []
for label, model, effort in [
    ("opus · effort=high", OPUS, "high"),
    ("opus · effort=medium", OPUS, "medium"),
    ("opus · effort=low", OPUS, "low"),
    ("sonnet · effort=high", SONNET, "high"),
    ("sonnet · effort=medium", SONNET, "medium"),
    ("sonnet · effort=low", SONNET, "low"),
    ("haiku", HAIKU, None),
]:
    trials = []
    for trial in (1, 2):
        run_eval(
            partial(adjudicate, model=model, effort=effort, cache=True),
            label,
            quiet=True,
            trial=trial,
        )
        trials.append(dict(run_eval.last))
    LADDER.append((label, trials))
```

Read the results from the top and stop where the bar breaks. In the guide's run, the first five rungs (all three Opus levels, plus Sonnet at high and medium) scored 10/10 in both trials. Sonnet at low effort was the first to slip, with 9/10 and 8/10.